# Design Note: Giving a Team's Claude the Right Context

**Goal.** A marketing team wants Claude, Anthropic's AI assistant, to help with a months-long campaign without each person pasting in background.

**Standing material goes in a Project.** A Project in Claude holds one ongoing piece of work. The team adds the files Claude should always have and a few lines of instruction about brand voice and format. Any conversation opened inside the Project already knows them. The sign that a Project was needed was familiar: people were uploading the same files and explaining the same rules again and again.

**Live material comes through connectors.** Connectors are found in the + menu and let Claude read and act in apps such as email, calendar, drive, chat and CRM. After a connector is switched on, all of that user's conversations can search the app and quote from it. Writing back happens only where the user permits it.

**Group requests happen in Slack.** Claude Tag brings Claude into the team's Slack workspace. Someone tags Claude in a channel or thread, and Claude does the task there. Its inputs are the conversation and the tools that the admin has connected, so the admin's setup determines which tools are available to it.

**Individual work stays in familiar apps.** Claude runs inside Excel, Word, PowerPoint, Outlook and Chrome, and on mobile. The analyst can therefore stay in Excel, and the writer in Word. The developer building the campaign site uses Claude Code, which places Claude in the terminal and editor for engineers and developers.